"what did we decide in Thursday's client call" is a question a user might put to Claude after a meeting. In the example given on one Claude marketplace page, Claude answers it from the person's own record of captured meetings and calls. The example appears in the listing for the Vibe AI plugin, which states that the reply is drawn from the user's Vibe AI record.